After adding a cluster-management plugin to Claude, a support engineer named Daniel isn't sure it is really connected. His first attempt returned an error, and he wants to know where to look.

The listing for the Kubernetes MCP Server, an MCP server that manages Kubernetes clusters via kubectl, gives a check and a fallback. To verify the connection, Daniel can ask Claude to list his pods or to create a test deployment.

If errors appear, the listing says to open a standard terminal and run:

```
kubectl get pods
```

This command shows whether he can connect to the cluster without credentials issues. It is a relevant test because the Kubernetes MCP Server works through kubectl and automatically connects to the current kubectl context, so the terminal check tries kubectl access on its own, outside Claude.